A developer who supports a private equity firm's internal tools is writing a short guide for deal teams. One vice president asks her what to type after the diligence checklist shortcut, and what happens if he leaves it blank.

For the `dd-checklist` command in the private-equity plugin of Anthropic's anthropics/financial-services repository, the argument is a company name. The command file shows this in its argument hint, the line that indicates what input the command expects:

```
argument-hint: "[company name]"
```

The file then covers both cases: "If a company name is provided, use it. Otherwise ask the user for the target company and deal details." Her guide can therefore say that typing the target's name tells Claude to use that name for the checklist, and that with no name the command instructs Claude to ask for the target company and the deal details.